Stop zero data retention (ZDR), but leave the mark alone: one status combination calls for exactly this response from a platform serving Claude to a marked end customer. Since ZDR and Enterprise Frontier Safeguards (EFS) share the eligibility mark, taking it off would cost the customer their EFS approval. The combination is a `programs.efs.status` of `active` alongside a feature that remains `inactive` beyond a few minutes, and that feature is `data_retention_exemption`.